**Q: Why does the ip-legal fto-triage skill care when we launch?**

Timing changes what the triage is for. The `fto-triage` skill in the ip-legal plugin of Anthropic's claude-for-legal repository gives a structured first look at patents that might block a product, and its fifth intake question asks how close the product is to launch.

If launch is months out, the skill treats the triage as early, and design-around (changing the product to avoid a patent) is on the table. If the product is already shipping, the skill describes the work as being in "cover-our-downside mode." In neither case does it conclude that the product is clear to launch, because the triage is not a freedom-to-operate opinion.